Chasing an intermittent problem in a formatting script, Bartek has been sprinkling print statements through it and writing to scratch files. He works on game tooling and wants to watch what happens while Claude Code runs the script.

The script is a hook, a shell command that Claude Code runs at a specific point in its lifecycle, and hook execution details are in the debug log. He can start Claude Code so that it writes the log to a known path:

```bash
claude --debug-file /tmp/claude.log
```

In another terminal, he follows the file:

```bash
tail -f /tmp/claude.log
```

If the problem shows up in a session that he started without that flag, there is no need to restart. Running `/debug` mid-session enables logging and lets him find the log path. For just the hook's outcome, `Ctrl+O` opens the transcript view.